Marisol runs IT for an architecture practice with six teams on Claude Enterprise. She wants a monthly view of what each team accomplishes with Claude, and she has two worries before starting: whether such analysis is already running without anyone having chosen it, and whether it will add to the bill.

Smart reports, which show a team's work with Claude and its cost, are off by default, so her practice has to enable them first. On price, each organization can run up to 10 a month at no charge. That allowance applies to the organization, not to each team. One report for each of Marisol's six teams uses six of the 10, which leaves four more that month at no charge.